Review digests for 2,000 campgrounds come back from a bulk Claude job, and the booking site's developer searches each digest for a campground name to decide where it belongs. Two sites called "Pine Lake" keep getting swapped, and failed items have no text to search.

The Message Batches API has a field for this link. Each request is submitted with a `custom_id`, such as `"request-1"` or a string built from the campground's database key, like `"camp-482"`. When the Anthropic Python SDK iterates the results, that value returns as `result.custom_id` alongside the outcome.

```python
outcomes = {}
for result in client.messages.batches.results(message_batch.id):
    outcomes[result.custom_id] = result.result.type
```

The ID is readable for all four result types (`"succeeded"`, `"errored"`, `"canceled"` and `"expired"`), so a failed campground is as easy to identify as a successful one.